**One of my users updated Claude Desktop last week, but in her long-running chat Claude still says its sandbox has no network. What should I tell her?**

Ask her to start a new conversation. In Chat in Claude Desktop on third-party (3P), the advanced file analysis sandbox, the local VM where Claude runs code against attachments, has network access in Claude Desktop 2.42304.0 or later. Once a device updates from an earlier version, commands can reach the hosts in `allowedEgressHosts` with no configuration change, and this includes existing conversations. If Claude nonetheless says in an existing conversation that the sandbox has no network access, a new conversation is the fix.

Commands remain limited to the listed hosts, apart from a plugin's command-line tool reaching the hosts its plugin declares.